The community marketplace names `claude-community`, `claude-plugins-community`, and `healthcare` are reserved in Claude Code, as are the plugin directory names `anthropic-plugin-directory` and `claude-plugin-directory`. You can't give a plugin marketplace any of these five names unless it comes from a `github` or `git` marketplace source under `github.com/anthropics/`. A marketplace source is the object that tells Claude Code where to fetch the marketplace file.